Deployment specialist Graciela rolls out Claude Code policy to Windows desktops at an engineering firm, and some staff also work in WSL. One morning she finds that she pushed a policy file with a syntax error. Her question is whether settings that users can write for themselves took over while her policy was broken.

With Claude Code 2.1.282, they did not. That release changed Windows/WSL managed settings so that an admin policy that is present but invalid or unreadable keeps the user-writable locations from applying. The admin policy can be in HKLM or in `managed-settings.json`. The user-writable locations held back are HKCU and WSL's `/etc/claude-code`.

Graciela's `managed-settings.json` was present but invalid, so it met that condition, and neither HKCU nor `/etc/claude-code` applied. The change describes a policy that exists and is broken or can't be read.